Bringing internet access to rural communities in Colombia is work that one organization on Anthropic's Claude for Nonprofits page helps with. Alongside that, it reported two specific uses of Claude: better monitoring of its projects, and building a platform that gathers global information on Community-Centered Connectivity Initiatives. The organization describing these uses is Colnodo.